An `Invalid argument` error in response to `/effort ultracode off` was what Claude Code versions earlier than v2.1.284 returned. On those same versions, switching on automatic workflow orchestration with the slash command also moved the session to the `xhigh` effort level. Neither behavior applies to v2.1.284 and later, where the off command works and orchestration runs at the session's own effort level. The command that used to force `xhigh` is `/effort ultracode`, which enables ultracode so that Claude plans multi-subagent dynamic workflows unprompted.